Olu's company reaches Claude through its Google Cloud project. He has a script that fetches customer enrollment links from `api.anthropic.com` and needs to know how much of it changes for their setup.

On Google Cloud (Anthropic managed), the beta Create Action URL endpoint for user profiles, which creates a link sending a profile's end customer to the Verification Portal, has its own address. It includes the project, the `global` location and `claudeOrganization/invoke` ahead of the usual path:

```bash
curl https://claude.googleapis.com/v1/projects/$ANTHROPIC_GOOGLE_CLOUD_PROJECT/locations/global/claudeOrganization/invoke/v1/user_profiles/$USER_PROFILE_ID/action_urls \
    -H 'Content-Type: application/json' \
    -H 'anthropic-version: 2026-10-21' \
    -H "Authorization: Bearer $(gcloud auth application-default print-access-token)" \
    -d '{"action": {"type": "enroll_end_user"}}'
```

The `anthropic-version: 2026-10-21` header and the `enroll_end_user` body match the direct Claude API call. Olu swaps the URL and the bearer token, and `USER_PROFILE_ID` still holds the profile's `uprof_...` ID.